A new on-call engineer at a travel agency is documenting what each run of the booking agent starts with: where it runs, which credentials it gets, what it is told first and what is attached to it.

The `anthropic_beta_deployment` data source in the Anthropic Terraform provider (`anthropics/anthropic`, public beta) exposes all four for a Claude Managed Agents deployment as read-only attributes. `environment_id` is the ID of the environment where sessions run. `vault_ids` lists the vaults supplying stored credentials. `initial_events` holds the events sent to each session immediately after creation. `resources` lists the resources attached to sessions; it echoes the input minus write-only credentials, so those credentials do not appear in what he reads back.

```hcl
output "environment" {
  value = data.anthropic_beta_deployment.booking.environment_id
}

output "vaults" {
  value = data.anthropic_beta_deployment.booking.vault_ids
}
```